Where should the permanent rules go? A Ruby developer building a tabletop-game rules referee wants baseline instructions in place from the start, while a colleague maintains a Go service for the same agent. Their first draft pushed those rules in as an event after each session began.

In Claude Managed Agents (beta), baseline instructions are the top-level system prompt, and the `system` field on the agent definition sets it. The spelling depends on the SDK language:

- Ruby: `system_`
- C# and Go: `System`
- Elsewhere: `system`

The Ruby developer therefore writes `system_`, and the Go colleague writes `System`.

The event in their draft, `system.message`, has a different job. On a model that supports it, the event appends system-level context to a session as a `role: "system"` turn, which suits mid-game changes such as a house rule. It does not replace the prompt that the agent definition sets.